**`kubectl delete namespace cma cma-server` and what goes with it**

This command finishes the uninstall of self-hosted Claude Managed Agents on Kubernetes:

```bash
kubectl delete namespace cma cma-server
```

`cma` is home to the dispatcher and the sandbox pods, and `cma-server` is home to the servers. The uninstall deletes both namespaces and everything in them. That covers Secrets, the `/workspace` volumes that belong to sessions, and any database that runs in either namespace. A database hosted anywhere else isn't touched.